An agent built on the Claude API needs generous output room per response: 64,000 tokens as the normal choice, and the ceiling of 128,000 where losing even one attempt to truncation would be expensive. At those sizes, use streaming to receive the response. Count any reply that ended because it hit the cap as failed; such replies carry `stop_reason: max_tokens`. The request parameter that takes the 64,000 or 128,000 value is `max_tokens`.